**Scope of the Cowork collector settings on users' computers**

The Cowork collector settings are the OTLP endpoint, protocol, headers and related fields under Monitoring in Organization settings > Data and privacy, available on Team and Enterprise plans. They apply to every Cowork session that runs on a user's computer in Claude Desktop, where OpenTelemetry monitoring requires version 1.1.4173 or later. They don't apply to Code tab sessions.